**Q: Which contract covers my Claude Team account at work, and how do I find out what it says?**

The governing document is the agreement between Anthropic and your organization. That holds for any Claude for Work plan account, whether the plan is Team or Enterprise. The parties to it are Anthropic and the organization, so the route to its contents runs through your company: contact your Primary Owner for details. The Primary Owner is the person your organization designated to manage members' Work accounts and the data associated with them. Anthropic's Consumer Terms of Service do not apply to use of the Claude for Work plan where Anthropic acts as the data processor.